A fitness coach's latest TikTok video has drawn hundreds of comments. Some are real questions, a few are rude, and one of his own replies contains a mistake he wants gone. He asks what he can do about each through Claude.

Windsor.ai for Social Media, a connector in the Claude marketplace, lists TikTok changes that all concern comments. It can reply to comments, hide them or unhide them. Deletion is narrower: it can delete the account's own comments and replies. So the coach can answer the questions, hide the rude remarks left by viewers, and delete his own mistaken reply. If he hides something by accident, he can unhide it. Publishing videos is not among the TikTok changes in the connector's listing. The listing also says Claude asks for confirmation of each change before it runs.